**We run MCP Tunnels on Kubernetes, and I'd like the tunnel pod to talk only to the places it has to. Does the chart help with that, or do I write all the egress rules by hand?**

The Helm chart for MCP Tunnels (private beta) has an optional NetworkPolicy for this. Turn it on in your values file to limit the tunnel pod's outbound traffic at the network level:

```yaml
networkPolicy:
  enabled: true
```

Next, fill in `networkPolicy.mcpServers` with pod label selectors or CIDR ranges that identify your upstream MCP servers; the chart's default values file has an example. You don't have to add rules for cloudflared, Cloudflare's tunnel agent, because the policy already lets it reach Cloudflare's edge. One condition applies: your cluster's CNI (its network plugin) must support NetworkPolicy.